`workflow_run.status_ended`, not `workflow_run.error`, is the event on which a Claude Managed Agents (beta) client stops tracking a dynamic workflow run. When a run is going to end with `result.type: "error"`, the server first sends `workflow_run.error` with the error's `type` and `message`. It then sends `workflow_run.status_ended`, where `result.error` repeats that same error. The client keeps the run in its active set between the two events and removes it on the second.